**Q: pr-review-crew: where's the entry point, and what do repo.py and solo.py do?**

In the pr-review-crew quickstart (anthropics/claude-quickstarts), the command line lives in `pipeline.py`, along with the crew's steps and their setups. You run it from your repository's root:

```bash
python /path/to/pipeline.py --repo . --base origin/main --head HEAD
```

`repo.py` deals with the pull request under review: its copies, its diff and its settings, plus what each agent reads. `solo.py` is the one-session setup. To see how the review steps are defined, or which setups `--setup` chooses among, such as `cheap` or `thorough`, open `pipeline.py`.